# Practice problems: `EnvironmentWorker.handle_item()`

These problems cover self-hosted environments in Claude Managed Agents, where a worker on your infrastructure executes tools. `EnvironmentWorker` is the SDK class for that worker, and `handle_item()` is the Python name of its single-item method (also spelled `handleItem()` and `HandleItem()`, depending on the SDK).

**Problem 1.** A container is launched through `ant beta:worker poll --on-work`. What arguments does `handle_item()` need inside it?

*Answer.* None. The IDs fall back to `ANTHROPIC_WORK_ID`, `ANTHROPIC_ENVIRONMENT_ID` and `ANTHROPIC_SESSION_ID`. The key can come from `ANTHROPIC_ENVIRONMENT_KEY`, and the per-session secret comes from `ANTHROPIC_WORK_SECRET`.

**Problem 2.** A worker was constructed with `environment_key` set to key A. The process also has key B in `ANTHROPIC_ENVIRONMENT_KEY`. No key is passed to `handle_item()`. Which one is used?

*Answer.* Key A. The worker's own `environment_key` comes first, and the variable is consulted only after it.

**Problem 3.** A scheduled job calls `handle_item()` in the hope of taking the next item from the queue. Does that work, and would `run_one()` do better?

*Answer.* Neither works. `handle_item()` services an item that something else has already claimed, and `run_one()` does not exist on `EnvironmentWorker`. Claiming belongs to `.run()` or to the mid-level poller.

**Problem 4.** The claimed item turns out not to be session work. Which check should the caller add before the call?

*Answer.* No check is required. `handle_item()` ignores non-session work items and force-stops them itself.